`server_tool_use` and `advisor_tool_result` are the two content blocks that record a call to the advisor tool (beta) in the Claude API. The advisor tool lets an executor model, the one running the agent loop, consult a higher-intelligence advisor model. When it fires, the executor emits a `server_tool_use` block with `name: "advisor"`, followed by an `advisor_tool_result` block in the returned content. Both blocks then live in the `messages` array alongside everything else, as Anthropic's May 13, 2026 computer use guide explains.